**Q: When we log Claude API 429s we only save the status code, which tells us little afterwards. Which response headers are worth recording?**

Capture two families of headers, where `*` stands for the part of the name that varies:

- `anthropic-ratelimit-*-limit` shows your rate limits.
- `anthropic-ratelimit-*-remaining` shows the quota you have left.

Reading them together tells you both what the ceiling is and how much room remains under it. That helps when handling a 429, since the Claude API limits requests per minute, input tokens per minute and output tokens per minute, and exceeding any one of them produces the same status. Record `retry-after` as well, which gives the seconds to wait before retrying. It is missing when the 429 comes from the monthly spend cap.